A hematologist preparing a talk wants a figure that shows how blood progenitor cells flow across her two-dimensional cell map, plus a second view with one arrow per cell. Her veloVI velocity estimates, which describe where cells are heading, are stored in the layer `veloVI_velocity`. The veloVI reference in the scvi-tools skill of Anthropic's bio-research plugin, in the knowledge-work-plugins repository, computes a velocity graph first and then draws both plots with scvelo (`scv`).

```python
scv.tl.velocity_graph(adata, vkey="veloVI_velocity")

scv.pl.velocity_embedding_stream(
    adata,
    basis="umap",
    vkey="veloVI_velocity",
    color="cell_type"
)

scv.pl.velocity_embedding(
    adata,
    basis="umap",
    vkey="veloVI_velocity",
    arrow_length=3,
    arrow_size=2,
    color="cell_type"
)
```

The stream function plots streamlines on the UMAP. The second plotting function draws individual cell arrows, with `arrow_length=3` and `arrow_size=2`. Both use `basis="umap"` and select the veloVI results through `vkey="veloVI_velocity"`.